Nested braces and quotes keep tripping up a community-radio volunteer who tests, from a shell, how Claude pulls contact details out of listener messages. One stray character in the inline JSON and the request is malformed.

The `ant` CLI takes the whole request as YAML. Structured outputs, the Claude API feature that makes a response follow a JSON schema, are set under `output_config`, then `format`, then `schema`, with `type: json_schema` beside the schema. Feed the YAML to `ant messages create` as a heredoc:

```bash
ant messages create <<'YAML'
model: claude-opus-5-6
max_tokens: 1024
messages:
  - role: user
    content: Priya here, reach me at priya@example.com about the jazz hour.
output_config:
  format:
    type: json_schema
    schema:
      type: object
      properties:
        name: {type: string}
        email: {type: string}
      required: [name, email]
      additionalProperties: false
YAML
```

The schema rules are unchanged in YAML: each object needs `additionalProperties: false`, and unsupported features return a 400 error. The JSON result arrives in the response's text content block.